**My tool-call counter reads the session event stream and reports far too few calls once the coordinator starts delegating. Am I dropping events?**

Probably not. In Claude Managed Agents (beta), the session-level stream of a multiagent session is the primary thread, and its view of subagents is condensed. It carries the coordinator's trace, thread status transitions and cross-thread messages, but not every tool call a subagent makes. To count a subagent's calls, list that thread's own events with `GET /v1/sessions/{sid}/threads/{tid}/events`. The Python SDK equivalent:

```python
client.beta.sessions.threads.events.list(thread_id, session_id=session_id)
```

A thread is the context-isolated event stream each agent runs in. You can get thread IDs from the `session_thread_id` on `session.thread_created` events, or by listing the session's threads.